Once a developer has settled on a model, written a system prompt and picked the tools, MCP servers and skills for an agent, those choices need a home that later sessions can use again. Claude Managed Agents keeps them in a reusable, versioned object called an agent configuration. Creating, configuring and testing an agent can also be done through a visual interface in the Claude Console, and that interface is the Console agent builder.